**Old CA or possible compromise? The order of checks**

Nobody on the team recognizes one of the certificate authorities (CAs) shown on a Claude Enterprise MCP tunnel's page. It might be an earlier CA that some install still serves, so that possibility is eliminated first, together with an Owner, as the opening check of the procedure for revoking an unused certificate. Revocation by the Owner doesn't close the matter if the CA's origin remains unknown afterward. In that case, also follow the response to a compromised MCP tunnel.